An accountant remembers that his team went over spending plans in the first week of March 2026, but he has no meeting number. All he can offer is the subject and a rough window of dates.

The zoom-mcp skill in the partner-built Zoom plugin of Anthropic's knowledge-work-plugins repository covers this case with `search_meetings`, a Zoom MCP tool that finds meetings by topic or time range. The skill says to use it when the user starts from what was discussed rather than from a known meeting ID, which matches the accountant's position.

```text
search_meetings
  q: "budget review"
  from: "2026-03-01"
  to: "2026-03-06"
  page_size: 10
```

Here `q` holds the search text. The `from` and `to` parameters bound the date range, with dates written like "2026-03-01", and `page_size` is set to 10 in this call.